# Design review: a Claude gateway for EFS customers

These comments review a proposed gateway for a platform that offers Enterprise Frontier Safeguards (EFS) and forwards customer requests to Claude.

**Proposal: set the customer's user profile ID only on the first call of a conversation.** Change this. The ID belongs on every request for that customer, in the `anthropic-user-profile-id` header.

**Proposal: log status codes and nothing else from responses.** Add one more record. Whenever a response has a `msg_...` message ID, write that ID to the log alongside the user profile ID. The pairing can help the team trace Safety Cases and Access Transparency records back to a particular customer.

**Proposal: run the platform's own internal tooling through the EFS workspace under a customer's profile.** Reject this. Requests for the platform's own use go through its internal organization and carry no user profile ID.

**Proposal: treat every customer without EFS the same way.** They fall into two groups. Those who get zero data retention (ZDR) in place of EFS use the workspace for ZDR traffic. Those who have neither program use the workspace without EFS.

**Proposal: switch on the first EFS customer's production traffic at deploy time.** Verify the setup before real requests go out. Where the platform holds the bucket, that means sending test requests with the customer's user profile ID through the workspace with EFS on. Keep the test content harmless, because Anthropic attributes those requests to the customer.